**`usage` is where thinking cost appears**

`usage`, returned with each Claude API response, reports output tokens and thinking tokens. It is the place to look for what thinking cost, because the summaries produced by `thinking={"type": "adaptive", "display": "summarized"}` give readable text and no measure of cost. In a tool-using agent, a single assistant turn can span multiple requests: a question that needs two successive lookups takes three. The turn's figures are the sums of output tokens and thinking tokens over every one of those requests.